An energy-comparison site lets visitors paste the text of a utility bill, and a backend step pulls out the supplier, tariff name and monthly usage. Later code expects those three items and nothing more, so the developer wants a model that will not add savings tips.

Claude Opus 4.8 on the Claude API suits this step because it interprets prompts literally and does not infer requests that nobody made. The benefits are precision and less thrash. That literalism generally performs better for structured extraction, for pipelines where predictable behavior matters, and for API use cases whose prompts have been carefully tuned. It also means the prompt has to be complete. If the developer later wants the billing period as well, or wants a rule applied to every meter on the bill, the prompt must say so explicitly.